A trivia game asks Claude for hints while a round is running, and a late hint is worthless, so a failed call should fail at once. The same program also writes an end-of-day recap, which is worth several more tries.

The `max_retries` option in the Anthropic Python SDK covers both needs. It sets how many times the SDK repeats a request after a retryable error, and it defaults to 2. Passing 0 to the client turns retries off for every request, while `with_options()` changes the count for a single request:

```python
from anthropic import Anthropic

client = Anthropic(max_retries=0)  # hints fail fast

recap = client.with_options(max_retries=5).messages.create(
    max_tokens=1024,
    messages=[{"role": "user", "content": "Write a recap of today's trivia rounds."}],
    model="claude-opus-5-6",
)
```

Hint requests made directly on `client` get one attempt, and the recap gets up to five retries.